After every Slack token renewal, a real estate listing alert service rebuilds the full login record from scratch: server address, app ID, permissions, secret and all. The developer wonders whether storing the renewed token takes that much.

With Claude Managed Agents, the login is an `mcp_oauth` credential in a vault, a store of credentials for MCP servers. Rotating it in the Ruby SDK takes a much shorter `auth` hash:

```ruby
client.beta.vaults.credentials.update(
  credential.id,
  vault_id: vault.id,
  auth: {
    type: "mcp_oauth",
    access_token: "xoxp-new-...",
    expires_at: "2026-05-15T00:00:00Z",
    refresh: {refresh_token: "xoxe-1-new-..."}
  }
)
```

`type: "mcp_oauth"` is repeated, and three values are new: the access token, its expiry and the refresh token, which remains nested under `refresh`. This update does not resend `mcp_server_url`, `token_endpoint`, `client_id`, `scope` or `token_endpoint_auth`, all of which were given when the credential was created.